**Roles come back fine, user list doesn't. Claude Compliance API**

*Key has `read:compliance_org_data` only. Users belong to the org, so I figured "org data" covered them.*

User listings sit under the other read scope. To list an organization's users, or to see the members of a group, a Compliance Access Key needs `read:compliance_user_data`. The organization metadata that `read:compliance_org_data` returns from the Compliance API consists of names, types, roles, and groups, so you can see that a group exists without seeing who belongs to it.

Scopes can't be edited on an existing key, so create a new one that includes `read:compliance_user_data` and delete the old one. Store it carefully, since that scope also reads chats, files, projects, and session transcripts in every organization the key covers.